Testing a link between Claude and an agency's Productive workspace does not have to involve live records. A separate server, called the Sandbox server, is available for trying things out while live data stays untouched. The Claude marketplace listing for the Productive connector mentions this server under its "Access and security" heading.